**Q: I just created a second organization under the same Anthropic account for a new project. Our first org has ZDR, which covers our Claude Code usage. The new one inherits it, right?**

No. Zero data retention (ZDR) is switched on per organization, and a new organization doesn't receive it automatically, even when it is created under an account whose existing organization already has it. Your Anthropic account team has to enable ZDR separately for the second organization, and again for every organization you add later.

Until that happens, treat Claude Code usage in the new organization as outside ZDR. Contact your account team, name the new organization, and ask them to enable ZDR for it.